**`mcpScheduledTaskApprovalLifetimeDays` and file-delete approvals**

`mcpScheduledTaskApprovalLifetimeDays` is a Claude Desktop managed configuration key whose scope grew in v5.1231.0 (2026-11-10). From that release, it also set the number of days that a scheduled Cowork task's approval to delete files in one of its folders stays valid. A value of `0` turns that delete approval off. With the key unset, the delete approval lasts 30 days, while the task's other approvals still have no limit.